Priya moved her team's agent platform from an EKS cluster to GKE and ran her usual health check. The count of spare, ready sandbox pods showed 0 instead of 2, and she assumed the install had failed.

Nothing was broken. The `cma-sandboxes` Helm chart, which runs self-hosted sandboxes for Claude Managed Agents on Kubernetes, handles its warm pool (pods kept ready before a session needs them) differently by platform. On the upstream Agent Sandbox controller it keeps 2 pods ready by default, set by `sandbox.warmPoolSize`. On the GKE Agent Sandbox add-on the pool is empty, and each session's sandbox is created when its first work item arrives. That took about eight seconds from creation to a running pod on a GKE Sandbox node with the image already pulled.

```sh
kubectl -n cma get sandboxwarmpool cma-sandbox   # READY should reach 2 (stays 0 on GKE)
```